**`Math.floor` in computer toolset coordinate scaling**

`Math.floor` rounds each scaled coordinate down in a TypeScript driver for the beta computer toolset, the SDK class for Claude's computer use tool. Multiply by the target size, divide by the size you're converting from, then floor. Python drivers get the same result from `//`. With the constants below, the screenshot point `[640, 360]` maps to display point `[1280, 720]`. Check that an incoming point lies inside the screenshot before scaling it.

```typescript
const SCREENSHOT_SIZE = { width: 1280, height: 720 };
const DISPLAY_SIZE = { width: 2560, height: 1440 };

// screenshot -> display
Math.floor((640 * DISPLAY_SIZE.width) / SCREENSHOT_SIZE.width); // 1280
Math.floor((360 * DISPLAY_SIZE.height) / SCREENSHOT_SIZE.height); // 720
// display -> screenshot
Math.floor((1280 * SCREENSHOT_SIZE.width) / DISPLAY_SIZE.width); // 640
```